Owen contributes to an open-source library and pushes his branches to a git remote called `fork` rather than `origin`. He wants the step that commits his work, pushes it and opens a pull request to treat that remote as the normal destination.

The Claude Code command in question is `/commit-push-pr`. It already auto-allowed `git push` to `origin`. Claude Code 2.1.206 (July 9, 2026) extended this to the repository's configured push remote, in addition to `origin`. The configured push remote means the one named in `remote.pushDefault`, or the sole remote when only one is configured.

Owen's clone has two remotes, so the sole-remote rule doesn't cover him. With `remote.pushDefault` set to `fork` in his git configuration, `/commit-push-pr` on 2.1.206 or later auto-allows the push there.